**Practice set with solutions: Claude's text editor tool**

The text editor tool lets Claude request file views and edits through the Messages API, and your application carries them out.

**Exercise 1.** Write the `tools` entry for a Claude 4 or later model.

*Solution.*
```json
{"type": "text_editor_20250728", "name": "str_replace_based_edit_tool"}
```
The string `text_editor_20250728` is the tool type, and `str_replace_based_edit_tool` is the tool name.

**Exercise 2.** A team lists its implementation work as: process Claude's responses; add security measures; write file helpers; handle tool calls. Put the steps in order.

*Solution.* Helper functions for reading, writing and modifying files come first. Handling tool calls according to command type is second, security measures third, and processing Claude's responses fourth.

**Exercise 3.** Line 19 of `primes.py` is a `for` statement indented four spaces and lacking its colon. Reconstruct the `input` that `claude-opus-5-6` sent to repair it with `str_replace`, the command that swaps one string for another.

*Solution.*
```json
{
  "command": "str_replace",
  "path": "primes.py",
  "old_str": "    for num in range(2, limit + 1)",
  "new_str": "    for num in range(2, limit + 1):"
}
```
The text to find and its replacement both retain the leading indentation, and they differ only in the final colon.

**Exercise 4.** A handler opens whatever `path` arrives in a tool call. Name two missing protections and the reason for them.

*Solution.* It needs file path validation, which prevents directory traversal, and permissions checks. Both are called for because the tool has access to the local filesystem, and adding proper security measures is the job of the application that implements it.